A number can be correct where it was produced and wrong where it is used. When one skill hands a figure to the next and the receiving skill accepts it as true in its own world, the error arises in the join between them. Anthropic's Small Business plugin names this as the shape common to the defects in its chain-seams guide (small-business/shared/chain-seams.md, in anthropics/knowledge-work-plugins). According to the guide, it repeats one level up the mistake treated in `absent-is-not-zero.md`, where a gap in the data was taken for a fact about the business.